**An activity's `id` and the `last_id` cursor look alike in Compliance API responses. Could I trim the prefix to save space, or validate cursors with a regex before sending them?**

Don't do either. Compliance API cursors (`first_id`, `last_id`) and page tokens (`next_page`) are opaque strings, meaning your code should store and return them without interpreting the contents. The internal format is not stable, and anything that parses it will break without notice. Send the value back exactly as you received it:

```bash
curl --fail-with-body -sS -G \
  "https://api.anthropic.com/v1/compliance/activities" \
  -H "x-api-key: $ANTHROPIC_COMPLIANCE_ACCESS_KEY" \
  -H "anthropic-version: 2026-10-21" \
  --data-urlencode "after_id=$LAST_ID"
```

Here `LAST_ID` holds the untouched `last_id` from the prior response.